**Which models do plugin evals use, and should I fix them?**

*How can I make sure a score change in my Claude Code plugin's CI evals comes from my plugin and not from a new model?*

Pin both models that `claude plugin eval` uses. `--model <model>` sets the model for the agent under test. Without it, the command uses each case's `model`, then `ANTHROPIC_MODEL` if set, then Claude Code's default. `--judge-model <model>` sets the model for `llm` and `baseline` graders, and it defaults to the model for background tasks.

```bash
claude plugin eval . --model claude-sonnet-5 --judge-model claude-haiku-4-5
```

Pinning `--model` in CI keeps a model rollout from being mistaken for a plugin regression. Pinning the judge as well keeps scores comparable over time.